**Reading a sample `mcp_tool_use` block**

`mcp_tool_use` marks the point in a Messages API response where Claude called a tool through the MCP connector (beta), the feature that reaches remote Model Context Protocol servers directly. In the sample, the tool is `echo`, it lives on the server `example-mcp`, and it received two parameters in `input`. The `id` identifies this particular call.

```json
{
  "type": "mcp_tool_use",
  "id": "mcptoolu_014Q35RayjACSWkSj4X2yov1",
  "name": "echo",
  "server_name": "example-mcp",
  "input": { "param1": "value1", "param2": "value2" }
}
```